**Q: How does the estate brief run its plan-versus-accounts check, and what if that call fails?**

Step 5 ("Compare") of the estate-and-tax-brief skill in Anthropic's Claude for Financial Advisors plugin dispatches the work to a subagent, `Agent(claude-for-financial-advisors:titling-compare)`. It runs in the foreground with `run_in_background: false`, so the result arrives as the call's result inside the same turn.

Three situations trigger the fallback: the dispatch errors, it is refused because the concurrent-subagent limit is reached, or it hasn't come back by the time the turn would otherwise end. In any of them the skill tells Claude to run the comparison by hand and never to end the turn with it outstanding.